The team behind a recipe website runs a Node backend and wants its content-migration agent's file work to happen there, starting only when a run begins.

Claude Managed Agents handles this with a self-hosted sandbox, where your worker executes the tools, woken by the `session.status_run_started` webhook. The TypeScript SDK supplies three beta calls: one verifies the delivery, one claims items from Anthropic's work queue until it is empty, and one services each claimed item.

```typescript
// verify the delivery
client.beta.webhooks.unwrap(body, {headers})

// claim items
client.beta.environments.work.poller({environmentId, environmentKey, blockMs: null,
  reclaimOlderThanMs: 2000, drain: true, autoStop: false})

// for each claimed item `work`
client.beta.environments.work.worker({workdir}).handleItem({workId, environmentId,
  sessionId, environmentKey, workSecret: work.secret})
```

`blockMs: null` makes polling non-blocking, and `autoStop: false` is right because `handleItem` force-stops the item. Run the last two calls in a detached promise. The TypeScript helpers need Node.js 22+, `/bin/bash`, and `unzip` and `tar` on `PATH`.